Take a cap of 600 seconds and three responses in an agent that uses async tools on the Claude Messages API. A lone `wait` call asking for 120 seconds is held for 120 at most. A lone `wait` call with no value, or a non-integer one, is held for up to 600. A `wait` call beside any other tool call isn't held, and all calls get immediate answers. Anthropic's Python loop takes the smallest valid number:

```python
limit = min([MAX_WAIT_SECONDS, *(t for t in timeouts if isinstance(t, int))])
```

The `timeouts` list comes from each `wait` call's `timeout_seconds` input.